`name` and `description` are the fields at the top of SKILL.md, the instruction file of a skill in Claude. They sit between two `---` lines. The `name` field says what the skill is called, and the `description` field says when to use it. A made-up skill for planning the day begins like this:

```markdown
---
name: day-planner
description: Use this when I ask you to plan my day.
---
```